**So people drift in and out of our Zoom calls all the time, and the host sometimes hands off. How does a bot keep track of that?**

Implement `IMeetingParticipantsCtrlEvent` from the Zoom Meeting SDK. The meeting-bots guide in the partner-built Zoom plugin for Claude overrides three of its callbacks: `onUserJoin`, `onUserLeft` and `onHostChangeNotification`. For arrivals, the guide loops over the list of user IDs, looks up each person with `GetUserByUserID(userId)`, and subscribes to their video if needed:

```cpp
void onUserJoin(IList<unsigned int>* lstUserID, const wchar_t* strUserList) override {
    for (int i = 0; i < lstUserID->GetCount(); i++) {
        unsigned int userId = lstUserID->GetItem(i);
        auto userInfo = m_participantsCtrl->GetUserByUserID(userId);
        log("User joined: " + userInfo->GetUserName());
        subscribeToUserVideo(userId);
    }
}
```